`code_execution` earns its own entry beside Claude API web search and web fetch tools dated `_20260209` or later when the application has its own use for running code: data analysis, file processing or visualization. In that case the type must be `code_execution_20260120` or later. Dynamic filtering, where Claude runs code to filter search results on Claude 4.6 and later models, is built into those web tools and does not call for this entry.

```json
{
  "tools": [
    { "type": "web_search_20260318", "name": "web_search" },
    { "type": "web_fetch_20260318", "name": "web_fetch" },
    { "type": "code_execution_20260120", "name": "code_execution" }
  ]
}
```